# Questions and Answers on the roadmap-update Skill

These answers reflect the `roadmap-update` skill in the Product Management plugin from Anthropic's repository anthropics/knowledge-work-plugins.

**Should a Gantt chart be shared externally?**
No. The Timeline / Gantt view is a calendar-based format showing start and end dates, durations, parallelism, sequencing and dependencies. It suits execution planning with engineering and exposes resource and scheduling conflicts, but outside audiences would take away false precision expectations.

**What kinds of dependency should a planner look for?**
There are five: technical (infrastructure work from another feature), team (work from another team such as design, platform or data), external (a vendor, partner or third-party integration), knowledge (research or investigation results needed before starting) and sequential (one feature shipping before another starts, owing to shared code or user flow).

**What happens to a low-value, high-effort item?**
The Value vs Effort Matrix, a 2x2 for visual prioritization in team planning sessions, labels it a Money pit, which is not to be done and leaves the backlog. Quick wins, high in value and low in effort, go first. Big bets, high on both axes, merit the investment once carefully planned and properly scoped. Fill-ins, low on both, use spare capacity. The matrix helps build shared understanding of tradeoffs.

**Is the 70/20/10 split among planned features, technical health and unplanned work fixed?**
It changes with context. Rapid growth shifts work toward scalability and performance, and a post-incident team favors reliability over features. Mature products invest more in tech debt and reliability, while new products do more feature work and less tech debt.